A QA lead setting up tau2-bench, Sierra's open-source benchmark for agentic tool use, finds that dependency resolution fails with a win32 complaint about one of the project's packages.

The τ-bench setup guide of Anthropic's "Picking the Right Model" workshop lists this as the third and least likely of three known install gotchas, which show up especially on `uv`: `livekit-agents>=1.5.0` has no win32 resolution. Since uv builds a universal lock over all optional extras, that one dependency can break `uv sync` even for someone who never intends to use it.

The mitigation is to drop the `voice` extra from `pyproject.toml`, which means deleting its block and removing it from the `all = [...]` meta-extra. The airline smoke test runs on the base install, so nothing it needs is lost. The stale `uv.lock` must be deleted before the next `uv sync`.